# Change review: Claude Code settings for preserving sessions from Claude Desktop on 3P

**Proposed change.** An administrator has already adjusted the session retention keys of Claude Desktop on third-party (3P) so that a group of developers keeps its sessions. The follow-up creates Claude Code managed settings on their laptops, which had none, with one key:

| Key | Value |
|---|---|
| `cleanupPeriodDays` | `36500` |

The developers also run Code sessions on an SSH host, and they sign in to the Enterprise Admin Console from Claude Code.

**Comment 1: the key and value are right.** Desktop retention keys leave Claude Code's own cleanup running. It removes older files such as checkpoints and large tool outputs, and it removes Code session conversations once a managed `cleanupPeriodDays` or a setting such as `desktopSessionCleanupPeriodDays` (user or managed settings) gives them an age limit.

**Comment 2: the scope is too narrow.** The value also belongs on each SSH host or WSL distribution where these users run Code sessions. It belongs in server-managed settings or a Claude apps gateway's `code` settings as well, if their Code sessions get those.

**Comment 3: newly created settings need a merge.** Wherever no managed settings existed before, `parentSettingsBehavior` must be `"merge"`, so that Claude Code keeps applying the managed policy from Claude Desktop.

**Comment 4: console settings would be ignored.** Because these developers sign in to the console from Claude Code, Claude Code ignores the console settings on their devices unless `forceLoginOrgUUID` is set.

**Revised laptop settings:**

| Key | Value |
|---|---|
| `cleanupPeriodDays` | `36500` |
| `parentSettingsBehavior` | `"merge"` |
| `forceLoginOrgUUID` | the organization's ID |

Approved once all changes deploy together. Claude Code then keeps these sessions' conversations, checkpoints and large tool outputs.